**Token counts on Claude Agent SDK spans**

Token counts are attributes on Claude Agent SDK OpenTelemetry spans such as `claude_code.llm_request`, the span that wraps each call to the Claude API. They are recorded when the underlying API request returns usage data. A request that fails or is aborted may therefore leave a span with no token counts. Durations, model names, and tool names differ in this respect, as they are recorded on every span. Tracing is in beta, and span names and attributes may change between releases.